# Admin briefing: Claude Code 2.1.333 and 2.1.334

Claude Code is Anthropic's agentic coding tool. Its 2.1.333 and 2.1.334 changelogs include several changes that matter to the people who manage it for an organization.

**Spend limits on the Gateway (2.1.333).** When a user has reached their spend limit, the Gateway's 429 response now carries `error.details.error_code: spend_limit_reached`.

**Plugin visibility (2.1.333).** The `/plugin` command has a new Built-in tab. It lists built-in plugins by group under plain names, and it shows the ones that the organization's settings lock on or off. The same release put an "Example prompts" switch in `/plugin`, which turns off the "Try …" examples in the empty prompt.

**Telemetry (2.1.333).** A mod is extension code that belongs to a plugin. Any mod can now send its own records to your OpenTelemetry collector, where they arrive as `claude_code.plugin_event`.

**Unlinking GitHub (2.1.334).** In Claude Code on the web, unlinking a GitHub account no longer turns off members' own scheduled tasks on that account's repositories. Scheduled tasks that run under Claude's agent identity are still turned off.

**Claude Tag settings (2.1.334).** Claude Tag admin settings, which cover Slack workspaces and channels, have a Connected apps section at the top. It shows the Slack connection, with a button to manage it. The menu on Slack workspace and channel pages also gained "Copy settings to…", which shares the access bundles attached there with other workspaces and channels.